**Tracking test runs over a session**

Verifying at the Stop event that tests were run takes tracking from earlier events, so one Claude Code example splits the job among three hooks. Setup happens in a SessionStart hook, which creates two counters:

```bash
#!/bin/bash
# Initialize session tracking
echo "0" > /tmp/test-count-$$
echo "0" > /tmp/build-count-$$
```

Tracking belongs to a PostToolUse hook, which raises the test counter if `.tool_name` is `Bash` and the string "test" appears in `.tool_result`. Verification falls to a Stop hook that reads the test counter. The plugin-dev toolkit's "Advanced Hook Use Cases" reference calls this coordination a cross-event workflow.